Windsor.ai for Paid Media, a Claude marketplace plugin, makes a broad set of changes in Meta Ads. It creates campaigns, ad sets and image, video and click-to-message ads, and it duplicates ad sets. It edits targeting, bids, schedules, ad copy, images and buttons, sets budgets and spend caps, pauses or enables items, and boosts posts. Claude asks the user to confirm each change, and new campaigns, ad sets and ads start paused or as drafts.